Whenever Omar, an accountant, tries to sign in to a company-provided connector in Claude Desktop, the attempt is blocked. His laptop is company-managed, but a Conditional Access policy that requires a managed device rejects the sign-in anyway.

The fix lies with his administrator. Claude Desktop v1.25927.0 (2026-08-04) added the subfield `managedMcpServers[].oauth.authFlow` to the managed configuration for MCP servers. It lets a managed connector sign in through the operating system's Microsoft Entra account broker on Windows and macOS, so that Conditional Access policies requiring a managed device no longer block it.

The administrator sets `authFlow` inside the `oauth` settings of that connector's `managedMcpServers` entry and deploys the change to machines on v1.25927.0 or later. Devices without a broker keep using browser sign-in, so the subfield does not change how those devices sign in.